A data analyst at a museum inherited a Python project whose dependencies were pinned long ago. She wants to add three things to its agents: sessions that start working on creation, live text from helper agents, and a per-agent setting for how hard Claude works. Before editing anything, she needs to know whether the pinned library is new enough.

For Claude Managed Agents, the minimum is `anthropic>=0.118.0`. That version of the Anthropic Python SDK is required for `initial_events` on `sessions.create`, for `event_deltas` on thread streams, and for `model.effort`. If her pin is older, she has to raise it first. The Claude Cookbook notebook that demonstrates these features (published July 15, 2026) installs a later release:

```python
%pip install -qU "anthropic>=2.0.0" python-dotenv
```

The features are in beta, so her calls also pass `betas=["managed-agents-2026-04-01"]`.